A clinical project manager is handed a colleague's protocol folder and wants to know when the work began and what the record looks like if nothing has happened beyond setup.

The folder came from the clinical-trial-protocol skill in Anthropic's anthropics/healthcare GitHub repository. The skill's initialization step writes `waypoints/intervention_metadata.json`, a file of intervention metadata used by all subsequent steps, and a newly created copy ends with three tracking fields:

```json
{
  "created_date": "YYYY-MM-DD",
  "protocol_status": "initialized",
  "completed_steps": []
}
```

The `created_date` field holds a date in YYYY-MM-DD format, which answers the manager's first question. For the second, a new file has `protocol_status` set to "initialized" and a `completed_steps` array with nothing in it. Those are the starting values that the skill tells Claude to write, so they are what the manager should expect from a project that has just been set up.